IG Group is a company that Anthropic's Claude Enterprise case study describes as a global leader in online trading and financial services. The company uses Claude for Work, Anthropic's offering for giving employees access to Claude, to streamline internal processes across its teams and departments. According to the case study, putting Claude in the hands of employees raised productivity, shortened time-to-market and delivered significant cost savings for IG Group.